Count the places where thinking can occur in a turn where Claude Opus 5.5 calls three tools one after another. If Claude thinks only once, there is exactly one place: the beginning, before any result exists. Allowing Claude to think again after each result adds three more, two of them before a following call and one before the answer. On Claude Platform, those added chances to reason come from interleaved thinking, the feature that places thinking between tool calls.